Getting rid of a Claude-made Android widget everywhere at once takes a single command, and there's no way to reverse it. The artifact goes, the copies on your other devices go, and usually the scheduled task goes along with its earlier runs and their chats. If the task survives, delete it under Scheduled. The command is "Delete widget," in the top menu of the widget's page in Claude for Android, where widgets are in beta for Pro, Max, and Ultra.